**Threat model excerpt: code inside a self-hosted sandbox**

Scope: Claude Managed Agents (beta) with a self-hosted sandbox, where the agent has the `bash` tool and a custom tool called `issue_refund`. A custom tool is one the team implements and serves itself. A permission policy, such as `always_ask` or `auto`, determines whether the model's call to a tool runs.

**Threat 1: the shell reads the custom tool's credentials.**
`issue_refund` keeps its payment credentials on the worker's host. A `bash` command that the agent runs is code on that same host, and it can reach those credentials directly.
*Does the policy help?* No. The policy is a decision about the model's tool call, and it doesn't stop other code on the host from reaching the tool's code or credentials.
*Mitigation:* Because `issue_refund` needs `always_ask`, serve it from a process that the sandbox can't reach. A tool that needs `auto` gets the same treatment.

**Threat 2: one tool execution interferes with another.**
A command leaves files or processes that affect a later execution.
*Does Anthropic help?* No. Its security boundary ends at the sandbox, and isolation between executions inside it falls entirely to the host team.
*Mitigation:* Design that isolation ourselves, apply least privilege to the process user, and mount only the directories the tools require.

**Threat 3: a malicious package ships in the image.**
*Does Anthropic help?* No. It doesn't inspect the sandbox image or runtime, so it can't verify the worker build or detect a supply-chain compromise.
*Mitigation:* Vet the image ourselves, drop unnecessary Linux capabilities, run as a non-root user, and use a read-only root filesystem.